**Q: My plugin works fine in my terminal because I export a toolchain setting in my shell profile. Under `claude plugin eval` it acts as if the variable isn't there. Doesn't the run inherit my environment?**

Only part of it. A Claude Code plugin eval run (v2.1.269 or later) receives an allowlist of variables from your shell, and the rest are withheld. The allowlist covers:

- basics such as `PATH` and locale
- proxy and certificate settings
- the variables that select and authenticate your model provider
- most `ANTHROPIC_*` and `CLAUDE_CODE_*` configuration
- anything named `EVAL_*`

A toolchain setting outside that list has to travel under an `EVAL_*` name. Export it in the shell that starts the suite and make the plugin read that name:

```bash
export EVAL_TOOLCHAIN_DIR=/opt/toolchain
```